# Planning memo: a weekend cluster upgrade and an MCP tunnel

An operations lead is scheduling two days of work on a Kubernetes cluster. The cluster runs an MCP tunnel stack, installed with Anthropic's Helm chart, that lets Claude Managed Agents sessions reach an internal wiki MCP server. An MCP tunnel carries traffic from Claude Platform to MCP servers in a private network. The feature is in research preview, and access has to be requested. Two proposals came up in planning.

**Proposal 1: archive the tunnel on Friday and bring it back on Monday.** Rejected. Archiving an MCP tunnel is permanent, so there would be nothing to bring back on Monday. The action fits a tunnel being retired for good. Its timing is also unforgiving: the tunnel refuses connections from the instant it is archived, with no grace period in which to finish a handover or reconsider. The tunnel stays unarchived through the upgrade. Traffic flows only while the tunnel stack is running and dialed in with the tunnel token, so none flows during the hours when the stack is down.

**Proposal 2: replace the tunnel token during the same window.** Accepted. The tunnel token is the value that the stack dials in with, shown in the **Connection** section of the tunnel's detail page in the Claude Console. Clicking **Rotate token** invalidates the current token and issues a new one, while cloudflared connections that are already established are not severed. The sequence is to rotate, redeploy the stack with the new value, and let the old connections drain. The rotation is recorded in the organization's Compliance API activity log.

After a rotation the tunnel remains in service under a new token. After **Archive** it never accepts a connection again.